A plain string such as "List the failing tests" reaches a Claude Managed Agents session from Go only after several layers of wrapping. The string becomes the `Text` of a text block, the block goes into a user message's `Content`, the user message becomes one entry in `Events`, and that list travels in `anthropic.BetaSessionEventSendParams`. The beta method that delivers it is `client.Beta.Sessions.Events.Send`, called once the event stream is already open.

```go
msg := &anthropic.BetaManagedAgentsUserMessageEventParams{
    Content: []anthropic.BetaManagedAgentsUserMessageEventParamsContentUnion{{
        OfText: &anthropic.BetaManagedAgentsTextBlockParam{Text: "List the failing tests"},
    }},
}
_, err := client.Beta.Sessions.Events.Send(ctx, session.ID, anthropic.BetaSessionEventSendParams{
    Events: []anthropic.BetaManagedAgentsEventParamsUnion{{OfUserMessage: msg}},
})
if err != nil {
    panic(err)
}
```